**Where does the fraud-detection skill keep its reference tables, and can I move them?**

The fraud-detection skill in Anthropic's anthropics/healthcare repository stores every reference table as a named table in one DuckDB database file:

```
~/.claude/data/healthcare/fraud-detection/data-cache/reference/<q>/reference.duckdb
```

Next to it sits `reference.meta.json`, which records provenance in the fields sourceUrl, release, rows and fetchedAt. That sibling file is where to look for where the data came from and when it was fetched.

Relocation is supported through an environment variable. Setting `$CLAUDE_HEALTHCARE_DATA` overrides the parent directory, `~/.claude/data/healthcare`, under which the reference database lives.